Sometimes a Claude for Government tenant administrator wants one directory group to receive a fixed Config value regardless of what its members' organizations chose, while everyone else in those organizations stays untouched. The administrator may also want organizations unable to define their own value for that group. Choosing **Must use this value** on the group's tenant-wide setting does both, for the people to whom that group's settings apply. This is a lock on a tenant-wide group setting.